**What the message thread helper offers besides sending a turn**

The message thread helper in Anthropic's SDKs wraps message threads, a beta Claude Messages API feature for keeping a conversation on the server for a short time. Sending a turn is its basic operation. It also supports streaming a turn, structured output and a tool runner on the thread, and it has `append`, `update`, `fork` and `params`. Its behavior in C#, Go, Java, PHP and Ruby matches its behavior in Python and TypeScript. The Rust SDK accepts the `thread` parameter but has no helper.